**Is there a way to run our M&A data room from inside Claude? We keep ours on Datasite.**

Yes. The Claude marketplace lists a plugin called Datasite, and its purpose is to connect Claude to your Datasite virtual data room. The tagline on the listing reads "Manage your M&A data room from Claude." After the connection is made, you work with the data room through Claude in natural language, for example to search documents or invite users. The plugin's page is at claude.com/marketplace/plugins/datasite, where an "Add to Claude" link opens in a new tab.